**Do I need to build my own sandbox so Claude can run Python?**

My understanding is that every tool on the Anthropic API needs me to write the function behind it. So for running code I'd have to host an interpreter myself, right? And could that code call my REST endpoints?

No hosting is needed. The code execution tool is a server-based tool, so you provide no implementation. You include its predefined tool schema in your request, and Claude can then choose to execute Python code in an isolated Docker container. Running code is optional; Claude decides whether to do it.

As for your endpoints, the answer is no. The container has no network access, so code running inside it cannot make external API calls.